**`verified_domains`**

`verified_domains` is a setting in the response of the Compliance API's Get effective organization settings endpoint, GET `/v1/compliance/organizations/{organization_id}/settings`. It lists the domains verified for the requested organization's parent organization rather than for the organization alone. As a result, every organization under that parent reports an identical list. Only API keys that are not restricted to a single organization receive this setting, so a key restricted to one organization will not find it in the `settings` array.